During a load test, a performance-testing assistant records an update in its history: "Job 8: 40 of 100 scenarios done. Checkout timed out." The operator aborts before Claude has responded to it. The developer's first idea is to append a failure notice underneath.

With async tools on the Claude Messages API, a slow call gets a `running` result first and later results afterward. When ending a call early with a `failed` result, the app checks whether a response from Claude follows the call's last result in `messages`. If none does, the `failed` result replaces that last result instead of being added as a second one. Here the replaced result is a progress update, so its output moves into the new result, or it is lost:

```json
{
  "type": "tool_result",
  "tool_use_id": "toolu_01",
  "content": "Job 8: 40 of 100 scenarios done. Checkout timed out. This tool call was stopped before it finished. Its outcome is unknown.",
  "status": "failed"
}
```